A set of twenty critical customer questions, all of which existing AI models had struggled with, sat at the center of one insurance company's hunt for an AI model. The questions dealt with complex coverage scenarios, insurance terminology and the details of specific benefit plans. The company was Newfront, which needed an AI for its benefits chatbot, and Anthropic's case study describes this search as the start of Newfront's path to Claude.